AWS Step Functions identifies an execution by an ARN such as `"arn:aws:states:...:exec-xyz"`, while a Model Context Protocol (MCP) client might refer to the same work as task `"client-abc-123"`. A server sitting between the two has to remember which belongs to which. Servers wrapping any workflow system that issues its own identifiers generally handle this with a mapping. SEP-1686, the Tasks proposal created on 2025-10-20 and since preserved as a historical record of the `2025-11-25` experimental feature, identifies that mapping as the main trade-off of having clients generate task IDs.